A library consortium's catalog assistant has just answered a question using an internal holdings server, and the developer reading the event log wants to know which component did what.

The server speaks the Model Context Protocol (MCP), and its tools are wrapped as custom tools in a Claude Managed Agents (beta) self-hosted sandbox. Custom tools are ones your own code executes, and the model calls a wrapped one exactly as it calls any other. Each call has three steps:

1. The agent emits an `agent.custom_tool_use` event.
2. The worker in your sandbox forwards the call, provided it is allowed, to the server on your network over the MCP session it holds open.
3. The worker posts what the server answered as the `user.custom_tool_result`.

In the log, a holdings lookup therefore appears as that pair of custom tool events.